**Q: My notes show two different automation rates for Dollar Shave Club with Kodif, 65% and 75%. Does Anthropic's case study really give both?**

Yes, both numbers appear. Anthropic's case study on Kodif, a customer support automation platform that uses Claude in Amazon Bedrock, says in its opening summary list that Kodif automates 65% of Dollar Shave Club's support tickets. Later, in its discussion of results, it says Dollar Shave Club achieved 75% automation. The case study does not explain the difference. Anyone citing the Dollar Shave Club result should report both figures or say which part of the case study the number comes from.